Using the computer use tool, Claude works with GUIs, web apps and other visual interfaces on the Claude API. It takes screenshots and issues mouse and keyboard commands. The environment that Claude operates can be provided in two ways: self-hosted, in which case the developer runs it, or Anthropic-hosted. For that reason the tool counts as either client-side or server-side.